**Q: Does the forecast tool in the Go MCP weather example take a city name as a string?**

A: No, it takes coordinates. In the Go weather server from the Model Context Protocol (MCP) tutorial, the forecast tool's input struct is `ForecastInput`, and it has exactly two fields, both `float64`:

```go
type ForecastInput struct {
	Latitude  float64 `json:"latitude" jsonschema:"Latitude of the location"`
	Longitude float64 `json:"longitude" jsonschema:"Longitude of the location"`
}
```

The `json` tags name the parameters `latitude` and `longitude`, in lowercase. The `jsonschema` tags supply their descriptions, "Latitude of the location" and "Longitude of the location". There is no field for a city or place name, so the location is always expressed as that pair of numbers.